# Pre-Flight Checklist for a Code-Review Run in Claude Managed Agents

Go through these points before sending cURL requests under `anthropic-version: 2026-10-21` and `anthropic-beta: managed-agents-2026-04-01`.

**On the agent (`POST /v1/agents`)**

- [ ] The `tools` array holds everything the reviewer uses. The built-in `agent_toolset_20260401` and a `custom` tool such as `run_linter` sit next to each other in that one array.
- [ ] Web access is off unless the job as described needs it. The switch is on the toolset entry:

```json
"configs": [
  { "name": "web_fetch", "enabled": false },
  { "name": "web_search", "enabled": false }
]
```

A general-purpose or open-ended job keeps both disabled. Setting `enabled` to true on either tool switches it on.

**On the session (`POST /v1/sessions`)**

- [ ] The agent already exists, and the reference uses a valid form. Both of these are used when creating sessions:

```json
"agent": { "type": "agent", "id": "agent_abc123", "version": 1 }
```

```json
"agent": { "type": "agent", "id": "agent_abc123" }
```

- [ ] Whichever form you choose, the body also has `"environment_id": "env_abc123"` (with your own environment's ID) and `"async_tools": { "type": "enabled" }`.
- [ ] You have decided on a label. `"title": "Code review session"` names the session, and a session can also be created with no `title`.
- [ ] The mounted repository points at the right branch. Inside the `github_repository` entry of `resources`, `"checkout": { "type": "branch", "name": "feature-branch" }` selects it.
- [ ] You have decided on a spend cap now. A `budget` is create-only, and its `amount` is in cents, so `"2500"` means $25.00.